# Code review: a cleanup script on the Anthropic Python SDK

The submitted function, where `client` is an Anthropic Python SDK client:

```python
def cleanup(client, agent_id, environment_id, batch_id, workspace_id, destination_id):
    client.beta.agents.delete(agent_id)
    client.beta.environments.archive(environment_id)  # delete it
    client.beta.messages.batches.cancel(batch_id)  # delete it
    client.organization.telemetry_destinations.workspaces.remove(workspace_id, destination_id)
```

**Line 1.** The beta Managed Agents resource `client.beta.agents` offers `create`, `retrieve`, `update`, `list` and `archive`, with no `delete`. Use `archive(agent_id)`, a POST to /v1/agents/{agent_id}/archive that returns a `BetaManagedAgentsAgent`.

**Line 2.** Comment and call disagree. In the beta `client.beta.environments`, `archive(environment_id)` posts to /v1/environments/{environment_id}/archive and returns a `BetaEnvironment`. Deleting is `delete(environment_id)`: DELETE /v1/environments/{environment_id}, returning `BetaEnvironmentDeleteResponse`.

**Line 3.** The same mismatch appears in beta message batches. `cancel(message_batch_id)` is a POST to /v1/messages/batches/{message_batch_id}/cancel and, like `create` and `retrieve`, returns a `BetaMessageBatch`. `delete(message_batch_id)` sends DELETE /v1/messages/batches/{message_batch_id} and returns `BetaDeletedMessageBatch`.

**Line 4.** The signature is `remove(workspace_id, *, destination_id)`, so `destination_id` has to be named. The matching `add(workspace_id, *, destination_id)` has the same rule. `remove` sends DELETE /v1/organizations/telemetry_destinations/{destination_id}/workspaces/{workspace_id} and returns `DeletedTelemetryDestinationWorkspace`, whereas `add` is a POST to that path returning `TelemetryDestinationWorkspace`.

Revised, with a final listing (`SyncPageCursor[TelemetryDestinationWorkspace]`) to inspect the destination's workspaces:

```python
def cleanup(client, agent_id, environment_id, batch_id, workspace_id, destination_id):
    client.beta.agents.archive(agent_id)
    client.beta.environments.delete(environment_id)
    client.beta.messages.batches.delete(batch_id)
    workspaces = client.organization.telemetry_destinations.workspaces
    workspaces.remove(workspace_id, destination_id=destination_id)
    return workspaces.list(destination_id)
```